**Q: Retry loop with hundreds of attempts: I'd guess the claude-tag-oncall waterfall stops giving each one its own row at some point?**

It does, at around 20. In the waterfall panel of a time chart zoom, where each step is a bar on its own row, Anthropic's claude-tag-oncall plugin has Claude draw retry attempts as separate rows so that a retry loop reads as a staircase. That holds up to about 20 attempts. Past that count, the whole run is collapsed into one row labelled "N attempts × T s". A short loop therefore shows every attempt individually, while a loop of hundreds takes up a single labelled row.